**Q: Reel covers keep getting cropped in previews. Which skill in Instagram Reels Skills - Automations.app handles that?**

Use `reels-cover-frame`. This skill in the Claude marketplace plugin plans a Reel cover and its text hierarchy, meaning the order of prominence among the words on the cover. The listing sets three aims for the plan: the cover should be truthful, it should be readable, and it should survive current feed and profile preview cropping. Both preview locations are named, so the skill considers the feed and the profile. Like the other 11 skills in the plugin, it is instruction-only, and its description speaks of planning the cover.